Priya, a backend developer, lets Claude Code refactor a payments module without approving each step. Midway through, a command doesn't run, and the denial reads:

```text
The server-side auto mode classifier gave no verdict (timed out), so auto mode cannot determine the safety of <tool>.
```

She wonders what went missing. In Claude Code's auto mode, a classifier checks actions so that they can be approved automatically. The phrase `gave no verdict` tells her that server-side classifier review left Claude Code without a usable verdict for this action, so auto mode couldn't determine whether it was safe.

The part in parentheses is the category. Claude Code includes one only when it can determine it, and `(timed out)` is one example. A denial with no parentheses has the same meaning. The tool that Claude tried to use appears where `<tool>` stands.